Fourteen model IDs across five families work with the browser and computer toolsets, which are in beta in Anthropic's Python and TypeScript SDKs:

- Fable: `claude-fable-5-2`, `claude-fable-5-1`, `claude-fable-5`
- Mythos: `claude-mythos-5-2`, `claude-mythos-5-1`, `claude-mythos-5`
- Opus: `claude-opus-5-6`, `claude-opus-5-5`, `claude-opus-5`, `claude-opus-4-8`
- Sonnet: `claude-sonnet-5-6`, `claude-sonnet-5-5`, `claude-sonnet-5`
- Haiku: `claude-haiku-5-5`

Opus has four supported IDs, Haiku has one, and the other three families have three apiece.